**Q: Am I right that the matter-workspace skill in the regulatory-legal plugin is basically file organization, not legal analysis?**

That's right. The skill, part of Anthropic's claude-for-legal repository, calls itself a "thin file-management layer." It is aimed at practitioners in private practice who serve multiple clients, whether they work solo, at a small firm or at a large firm. Those lawyers work across many matters, meaning separate clients or engagements, and the skill states the requirement plainly: "Context from one must not leak into another." Its job is to make that separation hold by managing the files and folders for each matter.